**Q: I want to tune only the byte-level stream watchdog in Claude Code and leave the event-level one alone. Is `CLAUDE_STREAM_IDLE_TIMEOUT_MS` my only option?**

There is a dedicated variable for that: `CLAUDE_BYTE_STREAM_IDLE_TIMEOUT_MS`. Claude Code's stream watchdogs abort a streaming response after a long silent pause, and this variable sets the timeout in milliseconds for the byte-level idle watchdog. When it is set, it takes precedence over `CLAUDE_STREAM_IDLE_TIMEOUT_MS` for that watchdog and leaves the event-level watchdog unchanged.

```bash
export CLAUDE_BYTE_STREAM_IDLE_TIMEOUT_MS="600000"
claude
```

The example gives the byte-level watchdog 10 minutes. Claude Code clamps the variable to between 10 seconds and 30 minutes, so values outside that range don't take effect as typed.